A help-desk ticket says: "You told us Claude could drive the simulated iPhone again. I restarted and nothing changed." The attached screenshot of the simulator pane in Claude Code Desktop (public beta, macOS) reads "Claude's iOS Simulator tools are turned off by your organization."

The administrator had set `allowMobileSimulatorToolsOutsideSandbox`, the key that keeps Claude's simulator tools on when managed settings require the sandbox, with their build scripts and apps running on the Mac outside it. When the message survives a restart, these misconfigurations are examples to check:

- The sandbox is required both in server-managed settings on claude.ai and on the Mac, but the key is in only one of them. It belongs in both.
- The key sits in the managed settings file on a Mac whose MDM (mobile device management) profile sets a policy key. It should move to the profile.
- The value is the string `"true"`. It must be the Boolean `true`.